Before trusting a published score, a developer of sheet-music notation software wants to know who judged the patches and whether long answers were chopped off midway. His own agent edits a repository and must pass its tests.

Anthropic's internal agentic-coding benchmark measures similar work. It has 370 repository tasks, and each repository's own tests decide whether an attempt counts as solved. The API figures came from a plain API agent with an output cap, a limit on generated tokens, of 128,000. In the Claude Sonnet 5.5 runs on September 24, 2026, that cap cut off none of the attempts, so truncation does not explain that model's 77.8% at `high` effort or its 62.7% at `medium`.

For a comparable trial, he grades with his repository's tests, uses the same 128,000-token cap, and counts how many attempts hit it.